**Who approves breaking changes to the Model Context Protocol**

Breaking changes and major revisions of the Model Context Protocol (MCP) specification are approved by the same people who approve the project's Maintainers. They cast votes on governance matters and on Specification Enhancement Proposals (SEPs), and their administrative rights extend to every MCP repository. Their names appear in the project's `MAINTAINERS.md` file. These privileges come with the Core Maintainer role.